Nadia, who builds tooling for a sales team, has learned that her Zoom app on Windows times out at sign-in because it never handles system messages. Now she wants to know precisely what to add and where.

The Zoom plugin in Anthropic's knowledge-work-plugins repository describes the fix in its Windows Meeting SDK checklist: a loop that calls `PeekMessage()` with the `PM_REMOVE` flag and passes each message to `TranslateMessage()` and `DispatchMessage()`.

```cpp
MSG msg;
while (PeekMessage(&msg, NULL, 0, 0, PM_REMOVE)) {
    TranslateMessage(&msg);
    DispatchMessage(&msg);
}
```

The checklist calls for this loop in two places: during the wait for authentication and in the main event loop. Nadia adds it to both. The plugin's Windows Message Loop Guide (`windows-message-loop.md`) holds the complete solution.